**`claudeCode.claudeProcessWrapper` with your own binary**

`claudeCode.claudeProcessWrapper` also lets the chat panel of the Claude Code VS Code extension run your own `claude` binary when the extension already bundles one. In that case, set it to a binary from Claude Code v2.1.339 or later. Expect side effects once the setting has a value. For example, conversations can start in a different permission mode, and terminal and tab access is unavailable.

```json
"claudeCode.claudeProcessWrapper": "/path/to/your/claude"
```